**How much glue code should I estimate for exposing an MCP server's tools to Claude in Go?**

*I'm sizing tickets and budgeted two days for translating schemas and results.*

Cut that ticket. Anthropic's Go SDK for the Claude API turns a Model Context Protocol (MCP) server's tools into tools for its beta tool runner, the helper that runs the tool use loop automatically. Converting the schemas or the results by hand is work you shouldn't do. Install the package first:

```
go get github.com/anthropics/anthropic-sdk-go/v2/mcp
```

After that, `mcp.NewBetaTool(mcpTool, session)` takes one MCP tool and your open MCP session and returns a tool the runner accepts. What remains is connecting to the server, looping over its tools and building the runner.